A student writing her own agent loop receives three desktop actions in a single turn. Should she run them in parallel? If the second fails, does the third still run? And what belongs on her replies?

Her loop uses `computer_toolset_20260801`, the shape of Anthropic's computer use tool in which each computer action is a separate member tool. The README of the Anthropic Computer Use Demo (anthropics/claude-quickstarts) gives the rules. Member calls within a turn run sequentially and stop on the first failure, so the three actions go in order, and a failed second action means the third is not run. Every `tool_result` answering a member call carries the same `toolset_name` as the call, which for this toolset is:

```
toolset_name: "computer"
```